Even with WebFetch disallowed by organization policy, an `http.fetch` hook refusing requests in a policy mod, a `WebFetch` deny rule, and both `CLAUDE_CODE_DISABLE_WEB_FETCH` and `CLAUDE_CODE_DISABLE_NONESSENTIAL_TRAFFIC` set, a Claude Code mod retains a path to the network. Mods are unsandboxed plugins that act as the user, and a separate program one of them launches connects with whatever access that user has. The mods API call that starts such a program is `$.process.run`.